**Comparing the artist, track and festival tools in Viberate music data**

The Viberate music data plugin, found in the Claude marketplace on claude.com, puts music industry data inside Claude through named tools. The tools whose names begin with `get_artist`, `get_track` or `get_festival` form three groups of unequal size: eight for artists, four for tracks and three for festivals. The table sets them side by side by the ending of each name.

| Name ending | Artist | Track | Festival |
|---|---|---|---|
| chart | `get_artist_chart` | `get_track_chart` | `get_festival_chart` |
| details | `get_artist_details` | `get_track_details` | `get_festival_details` |
| metrics | `get_artist_metrics` | `get_track_metrics` | none |
| spotify_playlists | `get_artist_spotify_playlists` | `get_track_spotify_playlists` | none |
| audience | `get_artist_audience` | none | none |
| events | `get_artist_events` | none | none |
| top_tracks_by_channel | `get_artist_top_tracks_by_channel` | none | none |
| tracks | `get_artist_tracks` | none | none |
| lineup | none | none | `get_festival_lineup` |

Chart and details are the only endings that all three groups share. Metrics and Spotify playlists appear for artists and for tracks, but the festival group has neither. Every one of the four track tools thus has an artist counterpart with the same ending.

Four endings belong to artists alone: audience, events, top tracks by channel, and tracks. Festivals have a single ending of their own, the lineup.

One further tool, `get_reference_data`, starts with `get_` like the others yet carries no artist, track or festival in its name, so it sits outside the three columns.